**Q: Has anyone in T-Mobile's leadership said on the record what excites them about using Claude?**

A: Jeff Simon, Executive Vice President and Chief Information Officer at T-Mobile, did so in Anthropic's December 17, 2026 article "How T-Mobile uses Claude to reimagine the customer experience." He said: "One of the most exciting ways that we're using Claude is to deliver new value propositions to our customers faster and easier than ever before." The quotation followed the article's account of T-Mix, the offering for personalizing wireless plans and benefits that T-Mobile built in just a few months with Claude helping its engineers.